**Q: A labmate told me the risk assessment skill in Anthropic's Bio-Research plugin treats switching tissues as a legitimate way to lower risk, with intestine to liver as the example. Did she get that right?**

Yes. The strategy is named "Change the System", and it asks whether there is a different biological system with similar scientific value but lower technical risk. In the skill's example, the original system is intestinal epithelium, which is hard to manipulate genetically. The alternative is liver, where easier genetic manipulation options exist.

Both conditions in the question matter: the new system should lower technical risk, which concerns whether the technology can do what's needed, and it should offer similar scientific value. This is Strategy 4 of the five that the skill offers for high-risk assumptions.